**What plugin availability doesn't control**

Plugin availability, set in **Organization settings** for a Claude Team or Enterprise organization, decides whether a plugin is hidden, available for members to install, installed for everyone, or required in claude.ai and Cowork. Four related areas are controlled separately from it: connectors, Claude Code policy, monitoring, and directory submissions. Each has its own settings or process.